Tell the briefing agent in the Agent SDK workshop's guided demo (Claude Agent SDK, Python, `claude-sonnet-4-6`) that you prefer bullet points over paragraphs, and at Stage 3 it records that with a `save_memory` call. The next `./workshop demo` run prints the stored note before the agent begins, and the new briefing should follow it with no reminder:

```
Loaded memories from previous sessions:
  • [preferences] User prefers bullet points over prose paragraphs  (2026-03-05 14:32)
```

This stage is enabled in `config.py` by keeping `ENABLE_TOOLS` and `ENABLE_SUBAGENTS` set to `True` and adding `ENABLE_MEMORY = True`.